**Q: First week with Claude and PHP. Long reports stop mid-sentence. How do I detect that and try again with more room?**

Check each message's stop reason in the PHP SDK's tool runner (beta) for the Claude API. `max_tokens` means the response hit the token limit. Calling `setMessagesParams()` then discards the truncated message, and the next iteration retries with the new budget. Array keys are camelCase (`maxTokens`), matching the named parameters of `toolRunner()`. Break at a ceiling, 8192 here. This example uses Claude Opus 5.6 and your `$getWeather` tool:

```php
use Anthropic\Beta\Messages\BetaStopReason;

$runner = $client->beta->messages->toolRunner(
    maxTokens: 1024,
    messages: [
        ['role' => 'user', 'content' => 'Give a detailed weather report for every major US city.'],
    ],
    model: Model::CLAUDE_OPUS_5_6,
    tools: [$getWeather],
    maxIterations: 10,
);

$maxTokenCeiling = 8192;

foreach ($runner as $message) {
    if ($message->stopReason === BetaStopReason::MAX_TOKENS->value) {
        $current = $runner->getParams()['maxTokens'];
        if ($current >= $maxTokenCeiling) {
            break;
        }
        $doubled = min($current * 2, $maxTokenCeiling);
        $runner->setMessagesParams(['maxTokens' => $doubled]);
    }
}
```